The weekly report for a product-description generator claims a 100 percent completion rate, yet shop owners say they often abandon drafts partway. The developer counts every idle event with stop reason `end_turn` as a success.

In Claude Managed Agents (beta), a `session.status_idle` event says that the agent has stopped and is waiting for input, and `stop_reason.type` says why. A turn cut short by `user.interrupt` reports `end_turn`, exactly as a turn that completes on its own does, so that field can't separate the two.

The stream offers another clue, because the `user.interrupt` event appears on it once the interrupt applies. This Python loop tracks it:

```python
interrupted = False
with client.beta.sessions.events.stream(session.id) as stream:
    for event in stream:
        if event.type == "user.interrupt":
            interrupted = True
        elif event.type == "session.status_idle":
            if event.stop_reason.type == "end_turn":
                print("abandoned" if interrupted else "finished")
                break
```